A meal-kit company's support assistant logs one number per turn, the count of cached tokens read. When it falls to zero, nobody can tell whether the code altered the prompt or the stored entry was simply gone.

Cache diagnostics on the Claude Messages API supplies the missing signal. Send the previous response's `id` as `diagnostics.previous_message_id`. The response's `diagnostics` field then tells you whether the request changed, while `usage.cache_read_input_tokens` tells you whether the prompt cache hit. The comparison concerns request structure and is independent of the cache outcome, so reading both values together shows where to look. In the Python SDK, where `SYSTEM`, `messages` and `prev_id` hold the system prompt, history and prior response `id`:

```python
response = client.beta.messages.create(
    model="claude-opus-5-6",
    max_tokens=1024,
    cache_control={"type": "ephemeral"},
    system=SYSTEM,
    messages=messages,
    diagnostics={"previous_message_id": prev_id},
)
print(response.diagnostics, response.usage.cache_read_input_tokens)
```